**What `reason` reveals under `mode: "best_effort"`**

`mode: "best_effort"`, sent with a fallback credit token in a test request, gives a developer a response whose `reason` explains why the token isn't being applied. When `usage.fallback_credit.status` is `not_applied`, `reason` names the check that failed. The test is a billed request, so it costs money. The token comes from a refusal under fallback credit, a Claude Platform beta with the header `fallback-credit-2026-07-01`.